Amara manages tooling for a consultancy with many Slack channels, each wired to different Claude Code setups. When someone adds a new secret, she wants to post a note in the channel it relates to, and so far she has guessed from the secret's name.

The Compliance API feed (`GET /v1/compliance/activities`) gives her the location directly. On a `ccr_agent_proxy_credential_created` activity, the `authorization_basis` object names where the credential's agent proxy profile is bound in Slack. `slack_channel_id` is the channel, such as "C01ABC...". `slack_team_id` is the workspace, such as "T01ABC...". `slack_enterprise_id` is the Enterprise Grid organization containing that workspace, such as "E01ABC...", and it is empty when the workspace does not belong to one. Because `authorization_basis` is absent for system-initiated creations and provisioning-link credentials, her notifier skips those events.